"How many of these handed-over turns lose their reasoning?" asks an engineer at a pet-insurance quote service. A partner company starts each chat on Claude Fable 5.2 under its own unlinked account, then passes the transcript along. Her requests all succeed, so her error logs tell her nothing.

The API discards Claude Fable 5.2 and Claude Mythos 5.2 thinking blocks (the model's earlier reasoning) that arrive from an account other than the producing one or an account linked to it. To see those drops, she sends the beta header `thinking-binding-controls-2026-08-01`. The response then has an entry in `input_transformations` for every dropped block, marked `reason: "organization_binding_mismatch"`, and she can count those entries. This reporting is in beta and applies on the Claude API and on Claude Models on Google Cloud (Google managed).